**I'm new to Cloud KMS and looking at the Create key form in the Google Cloud console. What should I pick so that Claude can use this key?**

For Claude's customer-managed encryption keys (CMEK), start on the **Key management** page, open or create a key ring, click **Create key**, and enter a name. Then select:

- **Protection level:** HSM
- **Key material:** Generated key
- **Purpose:** Symmetric encrypt/decrypt
- **Algorithm:** Google symmetric key

Before finishing, click **Additional settings** and then **Add label** to enter the organization label. Set **Key 1** to `anthropic-org-<ORGANIZATION_UUID>`, using your Anthropic organization ID in lowercase without the `org_` prefix, and set **Value 1** to `true`. Click **Create**.